A father whose hours were just cut needs groceries this week. He would like to use his phone to see where to go, hold a spot, and learn what other help he can get. Mid-Ohio Food Collective rebuilt its FreshTrak software with Claude for people in his position, whom it calls neighbors. FreshTrak began as a pantry check-in system. According to Anthropic's case study, it is now a platform that neighbors use directly through a mobile app, which the case study described as launching "this fall." In the app, a neighbor can find food, create a profile, and reserve a visit at participating pantries. The app also offers nutrition guidance, healthy recipes, health referrals and the other assistance the person qualifies for.